Plaintext WebSocket is what the proxy of a Claude Platform MCP tunnel (research preview) accepts on its listener; the TLS exchange sits inside that WebSocket stream. An HTTPS request aimed straight at the port therefore fails. If you run `curl https://<proxy>:8080` and see `wrong version number`, treat it as the expected outcome and move your test to the Messages API or a Managed Agent.